**Incident write-up: an overnight Claude Fable 5 run that lost its caller**

This is an illustrative incident, written in a blameless format.

*Background.* A platform team gave Claude Fable 5 a repository-wide refactor. The assignment suited the model, which is particularly effective at end-to-end work that a person would need hours, days, or weeks to finish. Compared with Claude Opus 4.8, it also stays productive across multiday, goal-directed runs and holds on to its instructions through long, complex tasks.

*What happened.* The harness, meaning the code that starts the model and collects its results, made one blocking call and waited. Its client timeout dated from the previous model and expired while Claude Fable 5 was still working.

*Cause.* Turn length had changed and the harness had not. With Claude Fable 5 at higher effort settings, one request on a hard task can occupy many minutes, and autonomous runs can stretch to hours. The effect is strongest when a task involves gathering context, building, and self-verifying, and this refactor involved all three. Teams find this one of the largest shifts in adjusting to the model.

*What was not the cause.* The team first suspected the subagents, the helper agents working in parallel on separate modules. Nothing pointed to them. Claude Fable 5 is significantly more dependable than Claude Opus 4.8 at dispatching and sustaining parallel subagents, and it reliably manages ongoing communication with long-running subagents and peer agents.

*Actions.*
1. Revise client timeouts, streaming, and user-facing progress indicators. These changes belong before a migration, and here they were made late.
2. Restructure the harness so that it no longer blocks, and let a scheduled job check on the run asynchronously.